**Finding out about model training use and storage time**

Four related questions each have an article for Anthropic's API, Console, Team and Enterprise customers. One article addresses whether a customer's data is used for model training, and another describes how personal data is used in model training. A third covers how long an organization's data is stored, while a fourth sets out data retention practices for what its title calls Covered Models. All four are on privacy.claude.com, in the Anthropic Privacy Center collection named Commercial Customers.